Ibrahim wants to discuss a refactor aloud, first at his desk and later from his phone. Voice calls in Claude Code, a beta on Pro, Max, Ultra, and Team plans, cover both, with different controls. At his desk, he opens a Claude Code session in Claude Desktop or at claude.ai/code, clicks "Talk to Claude" in the prompt box, and starts speaking; "End call" hangs up. On Claude Mobile for iOS or Android, he opens a cloud session and taps the voice mode icon, a sound wave symbol, then taps the X to finish. If that icon is missing from a cloud session on his phone, he needs to update the app. In either place, Claude replies out loud and passes requests to the session, while permission prompts and plan approvals still appear on screen.